To add a host to a Zoom Events hub, an app uses the OAuth scope `zoom_events:write:hub_host`, and to remove one it uses `zoom_events:delete:hub_host`. Seeing what exists relies on read scopes: `zoom_events:read:list_hubs` covers the hubs themselves, `zoom_events:read:list_hub_hosts` covers their hosts, and `zoom_events:read:list_hub_videos` covers their videos. All five have a twin ending in `:admin`, such as `zoom_events:write:hub_host:admin`. Together these endpoints make up the Hubs group in the Zoom plugin's Granular OAuth Scopes reference, in the partner-built folder of Anthropic's knowledge-work-plugins repository.